The Anthropic Computer Use Demo starts against the Claude API with one exported variable and one `docker run` command. The variable is `ANTHROPIC_API_KEY`, and its value is the API key found in the Claude Console. The command passes the key into the container, mounts `$HOME/.anthropic`, publishes ports 5900, 8501, 6080 and 8080, and runs the prebuilt image interactively.

```bash
export ANTHROPIC_API_KEY=%your_api_key%
docker run \
    -e ANTHROPIC_API_KEY=$ANTHROPIC_API_KEY \
    -v $HOME/.anthropic:/home/computeruse/.anthropic \
    -p 5900:5900 \
    -p 8501:8501 \
    -p 6080:6080 \
    -p 8080:8080 \
    -it ghcr.io/anthropics/anthropic-quickstarts:computer-use-demo-latest
```